**Running Claude Opus 5.6 with data retention in Claude Code on Amazon Bedrock**

To run Claude Opus 5.6 from Claude Code on Amazon Bedrock with prompts and responses retained, you enable a data retention mode under which AWS is able to review them. The change is made Region by Region, so a team working in two AWS Regions enables it in both. Accounts in AWS GovCloud (US) follow separate guidance on who can use the model. For other Regions, the mode to enable is named `aws_review`.